Once a year, a garden centre's plant-care assistant has to answer in the voice of a holiday elf for an in-store event. The Go team's workaround has been to build a whole second assistant, nearly identical to the first, and remember to retire it in January.

Claude Managed Agents offers a lighter route. The model, system prompt and tools normally live on the agent object, in the `Model`, `System` and `Tools` fields of the Anthropic Go SDK. A session, meaning a single run against that agent, can replace them by using the `agent_with_overrides` form of its `agent` parameter.

The override holds for that one session only. Event sessions can carry the elf system prompt while every other session keeps what is set on the agent. An existing agent is still required, created beforehand with `client.Beta.Agents.New()`, because the overrides adjust an agent for a run and do not stand in for one.